**Leadership wants the headlines from diligence and my working group wants the detail. Does the Corporate Legal plugin write for both, or do I get one summary for everyone?**

It writes for both. The deal-team-summary component of the Corporate Legal plugin, listed in the Claude marketplace, aggregates diligence findings into a deal team briefing pitched to its readers, or in the listing's words, "at the right altitude for the audience". Leadership gets an executive summary, and the team gets a working summary. The listing says the component is meant for requests such as "brief the deal team".